**Q: Our executor's replies are short and cheap, yet the advisor's share of the bill keeps growing. Which part of an advisor call costs the most, and why doesn't lowering the request's token limit help?**

The advisor's output is its largest cost driver. With the Claude API advisor tool (type `advisor_20260301`, in beta), a faster executor model consults a higher-intelligence advisor model mid-generation, and the advisor writes a plan or course correction. The top-level `max_tokens` on your Messages API request does not bound that output, so lowering it leaves advisor length untouched.

Two controls do affect it. You can ask the advisor for brevity with a line in the user message, which is a soft request. You can also set a separate `max_tokens` on the advisor tool definition, which is a hard ceiling for each call.